**Enterprise Frontier Safeguards (EFS)**, when offered to customers through Claude Platform on AWS or Claude Models on Google Cloud (Anthropic managed), doesn't begin with asking for access, provided the company is already approved. Setup on these two platforms opens with two actions in order. An admin accepts the terms, and the company then gets in touch with its Anthropic account team, which supplies whatever steps remain.